**Q: I've spent years untangling cross-service dependencies by hand. Does the Glean plugin for Claude have anything that traces them across our internal repos, and what does it search with?**

The agent for that is `codebase-navigator`. It navigates internal code repositories, and it does so via Glean code search. Tracing dependencies across systems is one of its three listed jobs in the Glean plugin for Claude. The other two are finding implementations and understanding patterns in the code. The plugin also has a separate skill with a similar name, `codebase-context`, which gathers architectural context about an internal system from code and documentation.